"Something is missing here," a new hire at a property management firm wrote after listing the pods that link Claude to the tenant-request system. She found a container built from `mcp-proxy` and no client image anywhere, and she suspected a half-finished install.

That combination identifies Helm chart 2, the earlier version from the research preview of MCP tunnels. Chart 2 uses `mcp-proxy` as its proxy image and has no tunnel client image, so nothing was left out.

To move to the current release in Claude Enterprise, she opens the tunnel's page in **Organization settings > Tunnels**. If it shows the banner "This is a beta tunnel", the tunnel can't be upgraded in place and must be replaced. She should never change the old install's chart, because with Argo CD or `helm template` nothing stops chart 3 from replacing it.